`/escalate` is the slash command in Anthropic's Customer Support plugin that packages an escalation for engineering, product or leadership. The package includes full context, reproduction steps and business impact. An illustrative example in the plugin's README uses this input:

```
/escalate API returning 500 errors intermittently — 3
     Enterprise customers reported this week
```

There the command pulls ticket history, identifies affected accounts, structures reproduction steps, assesses business impact and generates a structured escalation for engineering.